**Where does the `org:admin` token come from?**

*New to this. Removing a service account from a workspace in the Claude API apparently needs an "org:admin" token. Where would I even get one?*

There are two ways to obtain it. The first is to log in from the command line and ask for that scope:

```bash
ant auth login --scope org:admin
```

The second is a workload identity federation (WIF) rule. Either route gives you an OAuth access token with the `org:admin` scope, which is the credential that the Delete Service Account Workspace Member endpoint (`DELETE /v1/organizations/workspaces/{workspace_id}/service_accounts/{service_account_id}`) requires. An Admin API key is not a third option, since this endpoint doesn't accept one.